**`AllowedCallers`: type, value and required neighbor**

`AllowedCallers` on `anthropic.ToolParam` is typed `[]string` in Anthropic's Go SDK, and it is the field behind programmatic tool calling on the Claude API. A typical value is `[]string{"code_execution_20260120"}`. The field does not work alone: whenever a tool sets it, the request's `Tools` slice must also declare the code execution tool `CodeExecutionTool20260120Param`.

```go
Tools: []anthropic.ToolUnionParam{
    {OfCodeExecutionTool20260120: &anthropic.CodeExecutionTool20260120Param{}},
    {OfTool: &anthropic.ToolParam{
        Name:           "lookup_order",
        InputSchema:    anthropic.ToolInputSchemaParam{Properties: map[string]any{"order_id": map[string]any{"type": "string"}}},
        AllowedCallers: []string{"code_execution_20260120"},
    }},
},
```

No beta header is involved.